HIPAA eligibility does not extend to Claude Managed Agents (beta). Its status is "Not eligible," and that status covers every Managed Agents sub-feature. The session viewer, the Claude Console tool that shows what an agent did during a session, is one of those sub-features and carries the same status. The applicable endpoints are `/v1/agents`, `/v1/sessions` and `/v1/environments`.